**Q: I work at a home insurer, and we spend a lot sending people out to check wildfire exposure. Is there a realistic way Claude could help?**

Yes, fire risk assessment for home insurance is a practical use of Claude's vision capabilities, its ability to analyze images included in a message. Instead of sending inspectors to every property, an insurer can send satellite imagery through the Claude API and have Claude analyze it. A system like this looks for dense, close-packed trees near the residence, difficult access routes for emergency services, and branches overhanging the residence. Prompt quality matters here: a prompt that breaks the analysis into specific steps gives much more accurate and useful assessments than a simple request for a score.